Working from a shell script, a freelance data engineer tries to set up notes that his Claude Managed Agents agent will keep between runs. He adds a second beta value next to the usual one in his curl call and gets a 400.

Calls to `/v1/memory_stores` and its sub-resources take a different beta header: `agent-memory-2026-07-22` goes in place of `managed-agents-2026-04-01`, and sending both together returns the 400. In raw curl he must replace the value for that call, never append:

```
-H "anthropic-version: 2023-06-01"
-H "anthropic-beta: agent-memory-2026-07-22"
```

The SDKs and the `ant` CLI make this switch automatically. One case keeps the original header: attaching a memory store (a collection of text documents that survives across sessions) to a session is a session call, so that request still sends `anthropic-beta: managed-agents-2026-04-01`.